**Continuing a conversation without refetching an MCP server's tools**

After an MCP connector server joins a Claude Messages API conversation midway, a beta capability, later requests can skip asking that server for its tools. Two habits make this happen: the assistant message goes back exactly as received, and each request still carries `inline-tools-2026-09-15` along with a single `mcp-client` header, for example `mcp-client-2026-09-15`. Pinning the server's tool list is the alternative when you want to supply the list yourself. Otherwise, the list that gets reused is the one inside the returned assistant message, in its `mcp_tool_listing` block.